# Questions and answers: controlling which instructions Claude Code loads

**Our repository is set up for another coding agent. Must we write a `CLAUDE.md`?**
No. Claude Code v2.1.277 or later can take `AGENTS.md`, the file such repositories use, as its project instructions without an added `CLAUDE.md`, import, or setting. The exception is certain sessions where Claude can't read `AGENTS.md`; importing it from a `CLAUDE.md` covers those.

**Can I decide which kinds of instruction file load?**
Yes, with the **Project instructions** setting. It replaces the default with another choice, for example always reading `CLAUDE.md` and `AGENTS.md` together, reading `CLAUDE.md` alone, or reading nothing but your organization's managed instructions.

**How do I drop particular files on my machine only?**
Put a `claudeMdExcludes` array, which lists paths or glob patterns to skip, in `.claude/settings.local.json`. This one removes a top-level CLAUDE.md and a rules directory from a parent folder:

```json
{
  "claudeMdExcludes": [
    "**/monorepo/CLAUDE.md",
    "/home/user/monorepo/other-team/.claude/rules/**"
  ]
}
```

An organization's managed CLAUDE.md can't be excluded this way.

**One of my rules files is reached through a symlink. Which path should the pattern name?**
Either works. Whether the link is the file itself or its directory, a pattern that matches the path under `.claude/rules/` or the link target excludes the file. Versions before v2.1.239 were stricter: the pattern had to match the link target.